Whether an interrupted turn can be picked up again is shown by `stop_details.resumption` in the Claude Messages API response: the type `available` means that the application should resume it. This check matters when the API has cut off a request, on reaching its server timeout or earlier, and that request had Resumable Messages turned on (the beta feature for turns that stretch over multiple requests). What came back should be handled as truncated output. The stop reason for this situation, also in beta, is `server_timeout`.